**One of our users swears she had a chat open yesterday with Chat and Cowork unified on, yet her conversation count seems one short. Possible?**

It is possible. In List User Activity (`GET /v1/organizations/analytics/users`, Claude Enterprise, API key with the `read:analytics` scope), `chat_cowork_unified_metrics.chat.distinct_conversation_count` counts the distinct chat conversations a user took part in while Chat and Cowork unified (Cowork's features inside claude.ai chat) was on. A chat can be left out on a day when all of its messages count in `sessions.message_count`, on the Cowork side of the same object. The figure is also approximate in date-range mode (typical error under 2%) and null on aggregated rows where a distinct count cannot be computed.